**Keeping a nightly deployment on the latest reviewer prompt**

A scheduled Claude API deployment should pick up a rewritten agent prompt without anyone editing the deployment file. That happens when the deployment names its agent by file location, as in `agent: ../agents/reviewer.md`. Because the CLI pins agent and skill references to whichever version it has just applied, the change reaches every referencing resource during that same run. To attach a memory store with an access level, nest the location in an object: `path: ../memory_stores/review-notes.yaml` beside `access: read_write`, which stays intact. These relative path references are a feature of `ant apply`, available from `ant` CLI 1.30.0.